A null workspace, a null email address, and empty tags can all appear in a valid record of a Claude Code session run on a Claude Enterprise user's machine:

```json
{
  "type": "compliance_local_session",
  "id": "clls_01HyLqMnOpQrStUvWxYzAbCd",
  "organization_uuid": "9a1e0000-0000-0000-0000-000000000000",
  "workspace_id": null,
  "user": {
    "id": "user_01HqRsTuVwXyZaBcDeFgHiJk",
    "email_address": null
  },
  "product_surface": "claude_code",
  "created_at": "2026-07-08T09:15:43Z",
  "updated_at": "2026-07-08T09:52:10Z",
  "tags": {}
}
```

Populated tags look like `{"cost_code": "CC-4410"}`. Such records fill the `data` array, next to `next_page`, when a GET carrying the Compliance Access Key in `x-api-key`, the header `anthropic-version: 2026-10-21`, and URL-encoded parameters such as `limit=100` reaches the Compliance API at `https://api.anthropic.com/v1/compliance/apps/sessions/local`.